A real estate app has a listing lookup tool that returns a photo of the house along with its details. The developer now wants Claude to compare dozens of listings in a single script, and wonders whether the tool can keep sending photos. On the Claude API this is programmatic tool calling: Claude's code, running in a code execution container (tool version `code_execution_20260120` or later), invokes the tool and receives the result.

Photos cannot travel back this way. Each `tool_result` that answers a programmatic call needs `content` that is either a string or `text` blocks. Image blocks, document blocks and every other content block type are rejected. The listing tool should return its details as text, such as a JSON string:

```json
{
  "type": "tool_result",
  "tool_use_id": "toolu_01",
  "content": "{\"listing_id\": \"L7\", \"price\": 420000, \"bedrooms\": 3}"
}
```